**Limiting who can approve a tool call in Claude Code**

A mod author may want approval of a tool call to come from just two places: the permission dialog or a host's callback. Claude Code mods get this restriction through their answer to the `tool.check` event. It has a consequence for situations where nobody can be asked, because the call is then refused with the mod's reason. The setting that turns on this behavior is added to the mod's answer:

```
decider: "person"
```